**Shared managed sources, different keys**

Standard Claude Desktop and Claude Desktop on third-party (3P) look in the same places for managed configuration, so a profile or policy written for a standard deployment is also read on 3P. Reading the same location doesn't mean applying every key in it: Claude Desktop on 3P skips those scoped to standard deployments. A single standard-scoped key escapes that filtering, and its name is `forceLoginOrgUUID`.